The search result content block, `search_result`, packages your own text with a source and a title so that Claude can cite it in RAG (Retrieval-Augmented Generation) applications. In data handling terms, the feature is eligible for zero data retention. That eligibility has an exception attached, because restrictions apply to Covered Models. The status is stated for one applicable endpoint, `/v1/messages` with a `search_results` source.